**When the download doesn't match the setup steps**

The developer of a podcast show-notes generator unpacks a download that a colleague saved some time ago. She follows the quickstart for self-hosted Claude Managed Agents, which starts the server on one machine with Docker Compose, but she can't find a folder named `compose` anywhere in what she unpacked.

A release archive with no `compose` directory holds an earlier release of self-hosted Claude Managed Agents. The current quickstart's commands don't match that release, which explains why the steps don't line up with her files.

Her fix is to ask her Anthropic account team for the current release. If her team already had a deployment running on the earlier release, moving it forward would be a different task, covered by the procedure named Upgrade self-hosted Claude Managed Agents.